To trim storage, an ops engineer at a fitness-coaching startup sets every log to expire after seven days and plans a home-built file logger for Claude calls. The coaching app uses Claude in Amazon Bedrock on `bedrock-mantle`.

AWS logging is already part of the service: Claude in Amazon Bedrock emits logs to both CloudWatch and CloudTrail, so the engineer should look there before building anything.

The seven-day window is shorter than advised. Anthropic recommends retaining activity logs on a rolling basis of at least 30 days, for two purposes: understanding usage patterns and investigating potential issues. With one week of history, an oddity noticed ten days late would have no record left. Setting retention for these logs to 30 days or longer meets the recommendation.